**Pointing Claude Code at custom bubblewrap and socat binaries**

On a Linux or WSL machine where bubblewrap or socat is installed at a custom location, Claude Code can be told where each binary lives. Version 2.1.133 (May 7, 2026) made this possible through managed settings, with one sandbox key per program. The bubblewrap location goes in `sandbox.bwrapPath`, and the socat location goes in `sandbox.socatPath`.